# Code review: moving a deployment-run listing to Claude Platform on AWS

**Change under review.** A shell script lists Managed Agents deployment runs, the records created each time a deployment fires, through the beta List Deployment Runs endpoint. The original call targets the Claude API and authenticates with an API key sent as a bearer token:

```bash
curl https://api.anthropic.com/v1/deployment_runs \
    -H 'anthropic-version: 2026-10-21' \
    -H 'anthropic-beta: managed-agents-2026-04-01' \
    -H "Authorization: Bearer $ANTHROPIC_API_KEY"
```

The pull request adds an `AWS_REGION` variable, changes nothing else, and is titled "Port to Claude Platform on AWS".

**Comment 1: host.** The request still points at `api.anthropic.com`. Claude Platform on AWS uses a regional host, so the URL becomes `https://aws-external-anthropic.$AWS_REGION.api.aws/v1/deployment_runs`.

**Comment 2: authentication.** Remove the `Authorization: Bearer $ANTHROPIC_API_KEY` line. The AWS call is signed with AWS SigV4: `--aws-sigv4` names the region and the `aws-external-anthropic` service, `--user` carries the access key ID and secret, and the session token travels in `x-amz-security-token`.

**Comment 3: workspace.** Add `anthropic-workspace-id`, filled from `ANTHROPIC_AWS_WORKSPACE_ID`. That header is how the AWS call identifies the workspace.

**Comment 4: leave these alone.** The values `anthropic-version: 2026-10-21` and `anthropic-beta: managed-agents-2026-04-01` are identical on the Claude API, on Claude Platform on AWS and on Google Cloud (Anthropic managed).

**Suggested version:**

```bash
curl https://aws-external-anthropic.$AWS_REGION.api.aws/v1/deployment_runs \
    -H 'anthropic-version: 2026-10-21' \
    -H 'anthropic-beta: managed-agents-2026-04-01' \
    --aws-sigv4 "aws:amz:$AWS_REGION:aws-external-anthropic" \
    --user "$AWS_ACCESS_KEY_ID:$AWS_SECRET_ACCESS_KEY" \
    -H "x-amz-security-token: $AWS_SESSION_TOKEN" \
    -H "anthropic-workspace-id: $ANTHROPIC_AWS_WORKSPACE_ID"
```